Someone who wants Claude to help with Brevo work, whether that means segments, double opt-in, deliverability, reporting, testing, contact consent, transactional email, automation or email campaigns, can find 12 skills for those areas packaged together. The package appears among the plugins in the Claude marketplace under the name Brevo Skills – Automations.app.